`Permission denied` from `gpg --show-keys` on the Claude Desktop signing key means the system saved the key so that only root can read it. Since apt reads the key as a non-root user, leaving it that way would make `apt update` fail with `is not signed` while installing the Claude desktop app on Linux (beta). Making the file readable by all users fixes it, and the check is then run again:

```bash
sudo chmod a+r /usr/share/keyrings/claude-desktop-archive-keyring.asc
gpg --show-keys /usr/share/keyrings/claude-desktop-archive-keyring.asc
```